`effort`, the Claude Agent SDK option for how much reasoning Claude applies, can be set in two places. In the top-level `query()` options it sets the level for the session. On `AgentDefinition` it is a per-subagent field, and that value overrides the session level for that subagent. When `effort` is left unset, Claude Code resolves the effort level itself. Not every model supports the parameter. A session-level setting in Python looks like this:

```python
options = ClaudeAgentOptions(effort="high")
```